**Our load balancer already handles TLS. Can it sit in front of the self-hosted Agent Proxy for Claude Code, and is there a catch?**

It can. Set `SELF_HOSTED_AGENT_PROXY_TLS_TERMINATED_IN_FRONT=true` (the default is `false`) so the self-hosted Agent Proxy, which is in beta, knows that a load balancer or another proxy ends TLS ahead of it.

The catch is the hop from that terminator to the proxy's listener, the port where runners and sessions connect. That hop is plain HTTP, and the credentials of runners and sessions travel across it unencrypted, including the secret that a runner starts with. Keep the hop on loopback, or on a private network that nothing except the terminator can reach.